**`idle` status and late-appearing output files**

`idle` on a Claude Managed Agents (beta) session doesn't guarantee that every output file is already visible. A file written at the end of the last turn can need a few seconds after the change to `idle` before it shows in the session's file list. Since deleting the session permanently deletes the files it produced, confirm that the expected files are listed, download them, and only then delete.